**From supplier contract to annotated copy**

A purchasing officer named Devendra has a supplier agreement in PDF form. Before Friday he must flag two clauses, complete the order form attached to it, show that it was approved, sign it, and send a marked copy back. He wonders whether one tool covers all of it.

The PDF Viewer plugin for Claude lists each of these jobs. Its marketplace page says: "Mark up contracts, fill forms with visual feedback, stamp approvals, and place signatures — then download the annotated copy."

For Devendra, that means marking the two clauses in the plugin's live interactive viewer, filling in the form while seeing the results, adding an approval stamp, and placing his signature. The download comes last. Once the markup, form entries, stamp and signature are in place, he downloads the annotated copy of the PDF and sends it to the supplier.